Starting a fishing-regulations helper, a developer collects example code from colleagues and finds four different dated names for the tool that lets Claude read a link. It is unclear which one a new project should take.

All four are available versions of the web fetch tool on the Claude API:

- `web_fetch_20260318` is the latest. It supports dynamic filtering and adds response inclusion control for agentic workflows.
- `web_fetch_20260309` offers dynamic filtering and cache bypass.
- `web_fetch_20260209` offers dynamic filtering only.
- `web_fetch_20250910` is basic fetch.

Dynamic filtering means Claude writes and runs code that trims fetched content before it reaches the context window, and it needs Claude 4.6 or a later model, or Claude Mythos Preview. The version goes in the `type` field, shown here for the Python SDK:

```python
tools=[{"type": "web_fetch_20260318", "name": "web_fetch"}]
```